A nonprofit team that keeps re-explaining its program to Claude can put its grant context in a Project. If the team wants everyone to get the good version of its best prompt, that prompt can be codified as a Skill. Where staff paste in a CSV of donor data, a Connector can pull that data directly from its origin instead. Anthropic offers these three examples of moving past chat in its webinar "Claude for Nonprofits: Moving Your Workflow Beyond Chat".